**The math exit ticket in `k12-lesson-plan-creation`**

The exit ticket is the last phase of the Lesson Sequence in math plans built by Anthropic's `k12-lesson-plan-creation` skill, pulled in under its phase header with `from_shared:exit_ticket`. Before writing problems, Claude is told to enumerate the standard's structural cases from baseline to hardest. The exit ticket must be the structurally hardest enumerated case and never a mid-difficulty stand-in. For K–2, that means start-unknown or change-unknown. The case is named in `shared.exit_ticket.teacher`.